**How to Build a Remote.com API Integration with the Remote.com Plugin's Skills**

Four skills in the Remote.com plugin from the Claude marketplace cover different parts of writing an integration against the Remote.com REST API. One workable order for using them follows.

1. **Set up access with `remote-api-auth`.** This skill handles authenticating to the API and obtaining access tokens for an integration. It applies when setting up API access and when choosing between the two kinds of auth that it names: customer auth, which uses an API token, and partner auth, which uses OAuth.

2. **Locate the endpoint with `remote-api-integration`.** The job of this skill is building integrations that call the REST API at developer.remote.com for global HR, payroll and EOR (employer of record). Turn to it to find the right endpoint or scope, to read an endpoint's contract, or to make the REST calls.

3. **Prepare request bodies with `remote-api-forms`.** Remote.com has dynamic JSON-Schema form endpoints, and the skill describes them as the schema-first mechanism behind most REST writes. It builds and validates request bodies for those endpoints. Fetching a form schema is one occasion for using it.

4. **Handle events with `remote-api-webhooks`.** Receiving and verifying Remote.com webhooks falls to this skill. Subscribing to events uses this call:

```
POST /v1/webhook-callbacks
```

The same skill covers building the receiver and verifying the `X-Remote-Signature` HMAC (hash-based message authentication code).